An organization puts a spend limit in place through the Claude API by sending a POST to `/v1/organizations/spend_limits`, the Set Spend Limit operation. A GET on that same path shows the organization's limits and is named List Spend Limits. For one limit identified by ID, `/v1/organizations/spend_limits/{spend_limit_id}` accepts GET (Get Spend Limit) and DELETE (Delete Spend Limit).